A non-promptable support assistant, in Claude Platform's classification of offerings built on Claude, answers only from the developer's help content and declines everything else. The same kind of product is promptable, the other of the two classes, if end customers can also have it write code or an essay. The label "support assistant" settles nothing, because a developer's product is classified by what its end customers can do with it.